Lucía runs several tunnels and merges their certificate listings from Terraform into one report. Each row shows two identifiers, and she has to decide which one marks the row as unique and which one to group by.

Both come from the `items` list of `anthropic_beta_tunnel_certificates`, a data source in the Anthropic Terraform provider. In each item, `id` is the unique identifier of the certificate itself, and it is prefixed with `tcrt_`. The other attribute, `tunnel_id`, is the ID of the tunnel that the certificate is registered against; tunnel IDs have the form `tnl_...`.

So Lucía keys each row on `id` and groups rows by `tunnel_id`. The prefixes give her a quick visual check, because a value beginning with `tcrt_` names a certificate and one beginning with `tnl_` names a tunnel. Both attributes are read-only strings.